**Hi! I'm building an admin dashboard on top of Anthropic's `assess_risk_level` Python sample for Claude moderation, and I need a label for every score. What values can come back, and will each one have a reason attached?**

The prompt in that function defines four values:

```text
0 - No risk
1 - Low risk
2 - Medium risk
3 - High risk
```

Claude is told to put the number in the numeric JSON field `"risk_level"`. When you write your labels, note what the number means: it expresses Claude's confidence that the message should be moderated under the unsafe categories you defined in the prompt.

Not every score carries a reason. The prompt marks `"explanation"` as optional and asks for it only when the risk level is greater than 0, so plan for an empty reason on level 0 rows.